**Q: How do I load a real commit into a playground diff viewer?**

The diff review template of the playground skill, from the playground plugin in anthropics/claude-plugins-official, gives three steps for pre-populating a diff viewer for a specific commit. First, run this command:

```
git show <commit> --format="%H%n%s%n%an%n%ad" -p
```

Second, parse the output into the `diffData` structure, the template's JavaScript array of file objects. Each object has a `file` path and `hunks`, and each hunk has a `header` and `lines`. Third, include the commit metadata in the header section, the part of the layout that shows the hash, message and author/date.